Provocative testing and deception are examples of sensitive procedures that need a justification in the protocol, and centralized laboratory assessments are an example of a variability-reducing approach that should be noted where it is employed. Procedures themselves are discussed at a high level, with detail allowed to go into separate MOP or SOP documents, and visit-by-visit timing is left to Section 1.3, Schedule of Activities (SoA). These directions govern Section 8.1, Efficacy Assessments, of `FDA-Clinical-Protocol-Template.md`, an asset of the clinical-trial-protocol skill in the anthropics/healthcare repository.